**When an authorization server rejects `offline_access`**

To obtain a refresh token for silent refresh, Claude Desktop on 3P appends `offline_access` to the requested scopes when it sends access tokens to a gateway. An authorization server may refuse that value as an unknown scope. That rejection is the only reason to disable the behavior, which is controlled by `appendOfflineAccess` (default `true`) in `inferenceGatewayOidc`. After setting it to `false`, put the server's own refresh-token scope into `scopes`. The parent key is deprecated, with no end date.

```json
"appendOfflineAccess": false
```